The RocketReach plugin, according to its Claude marketplace listing, does three kinds of work for users of Claude Code and Cowork. It helps them find the right people and companies with rich search and buyer signals. It gives access to verified emails, phone numbers and social profiles. It also enriches accounts.